**Q: I'm listing my Claude Managed Agents deployments with Terraform. How do I see what gets sent to a session when it first starts?**

Look at `items.initial_events` in the `anthropic_beta_deployments` data source of the Anthropic Terraform provider (`anthropics/anthropic`, currently in public beta). That read-only list holds the events sent to each session immediately after the session is created. Every entry in the list has three nested read-only attributes:

- `system_message`, which carries system content blocks to append
- `user_define_outcome`, which carries a task specification and a grading rubric
- `user_message`, which carries the content blocks of a user message

Because these attributes are read-only, the data source reports them for existing deployments. You read them from the results, and you do not set them in the data block.